**Q: I'm in sales and have never coded. If I wanted to build something like the tools Anthropic's sales team uses, where did their builder say to begin?**

Jared Sires, who built those tools for Anthropic's sales team, gave advice with three steps: open Claude Code, find one task that's slowing you down, and ask Claude how to build a solution for it. He offered this to sellers wondering whether they could build something similar, as reported in Anthropic's June 5, 2026 article about his work. Sires had never written a line of code before joining Anthropic in 2024. One task he tackled was an overloaded inbox, for which he used Claude Code to create CLAFTS (Claude Drafts), a Gmail application that drafts replies to customer emails.